One kind of tool call stays in context however tool result clearing is configured on the Claude API. Lowering `trigger`, reducing `keep` or enabling `clear_tool_inputs` won't remove it, and its results stay too. The calls in question are those the application answered with `status: "running"`. This holds for every option of `clear_tool_uses_20250919`, the strategy in the context editing beta (header `context-management-2025-06-27`) that otherwise removes old tool results from the prompt.